**Q: Someone on my team mentioned a Claude Code "mod." I thought hooks were only commands, so is a mod some separate system from plugins?**

A mod is a kind of plugin. Claude Code plugins can include a hooks module, which is a set of hooks written as JavaScript functions, and any plugin that has a hooks module is called a mod. Ordinary hooks are commands that Claude Code runs at points in its lifecycle, such as after every edit. A hooks module goes further, because it can also draw panes and add commands. So commands aren't the only way to write hooks. Mods don't all come from outside, either: some of them are built into Claude Code.